# Troubleshooting: `Plugin "<name>" not found in marketplace "<marketplace>"` in Claude Code

Claude Code installs plugins from marketplaces, which are catalogs of plugins, and it looks names up in a copy of each catalog kept on your machine. When the name isn't in that copy, the install stops with this message. The text that follows it tells you where to start.

**The message carries a refresh hint.** The hint reads `Your local copy may be out of date — try claude plugin marketplace update <marketplace>` or `The marketplace couldn't be refreshed (...)`. Claude Code didn't refresh the marketplace before the lookup, for example because you were offline, so your catalog may be stale. Refresh it by name inside a Claude Code session, then install again:

```text
/plugin marketplace update <marketplace>
```

A successful refresh shows `✔ Updated 1 marketplace`. The terminal form, `claude plugin marketplace update`, prints `Updated marketplace: <name>` instead. If the second install attempt fails with the same message, treat it as the no-hint case below.

**The message carries no hint.** The plugin name is the likeliest problem. Open `/plugin` in a session, switch to **Discover**, and copy the name from the list rather than typing it from memory.

**Version note.** Before v2.1.232, Claude Code refreshed the marketplace named in an install only after the lookup had already missed, and only when auto-update was on for that marketplace.